# Design note: changing a tutoring agent's persona partway through a session

**Context.** Our tutoring product runs on Claude Managed Agents, which is in beta. A learner can move from practice mode to exam mode inside one session. In exam mode the agent should act as an examiner and stop offering hints.

**Decision.** At the switch, the application sends a `system.message` event. This event hands the agent privileged system-level context while the session is under way. A different persona and revised constraints are two of the cases it is meant for, along with context fetched at runtime.

**Consequences for the design.**

1. *The change persists.* The context governs the accompanying turn and every turn after it, so we send it once at the switch.
2. *The original prompt stays.* The server appends the event's content to the session's system context as a `role: "system"` turn. The top-level system prompt, set by the `system` field on the agent definition, is not replaced. Rules common to both modes therefore live in `system`, and the exam-mode text is written as an addition to them.
3. *There is room to split the text.* The event's `content` accepts 1–1,000 text items. We use one item for the persona and one for the constraints.
4. *Subagents don't receive it.* A `system.message` lands on the primary thread only. For the same reason, the API checks only the agent's primary model for support and leaves subagent models unchecked.

**Precondition.** The event works only on models that support mid-conversation system messages. Before release, we confirm that the agent's primary model supports them in Managed Agents.